**Q: How do I put a user into one of our RBAC groups through the Claude API instead of doing it by hand?**

Use the Add RBAC Group Member endpoint. It adds a User to an RBAC Group, and you call it with a POST request to this path:

```
POST /v1/organizations/rbac_groups/{rbac_group_id}/members
```

Replace `{rbac_group_id}` with the ID of the group and send the user's ID as `user_id` in the JSON body. Two conditions apply. The endpoint belongs to the RBAC Groups API, which only Claude Enterprise organizations can use. Also, if the group was provisioned by an identity provider (source type `"scim"`), its membership cannot be changed through the API.